**PermissionDecision, `additionalContext` and `systemMessage` in Claude Code hooks**

PermissionDecision was exposed to Claude Code hooks in version 1.0.59 on July 23, 2025, and the exposed values included "ask". In the same release, `additionalContext` became supported in the advanced JSON output of the UserPromptSubmit hook. The `systemMessage` field came a week later, in version 1.0.64 on July 30, 2025, as an addition to hook JSON output for displaying warnings and context.